A contractor is about to invoice a property management company for updates to a server that lets an AI agent read maintenance requests. How can he confirm the work is actually finished?

His MCP (Model Context Protocol) server depends on v1 of the TypeScript SDK, so the Node/TypeScript guide in the mcp-builder skill of Anthropic's anthropics/skills repository applies. Its quality checklist closes with five testing and build items. The build has to complete without errors, and dist/index.js has to be created and executable. The server must run from that file, all imports must resolve correctly, and sample tool calls must work as expected. The two commands involved are:

```bash
npm run build
node dist/index.js --help
```

The guide says always to ensure `npm run build` completes successfully before considering an implementation complete. It covers v1 only and directs new servers to a v2 guide.